Claude Sonnet 4's 1M token context window is large enough, according to Anthropic's announcement of August 12, 2025, for developers to process an entire codebase with over 75,000 lines of code in a single request. Anthropic gave a second measure of scale as well: dozens of research papers could fit into one request. The context window is the amount of material the model can take in at once.